Before a first call with a manufacturer, an account executive at an IT consultancy has several open questions. He needs to know who holds which job there, how to reach that person, what software the firm runs and whether anything has changed at the business lately.

The Vibe Prospecting plugin, found in the Claude marketplace, lets a user search any company or professional from within a Claude chat. According to its listing, a search gives access to emails, phone numbers, roles, growth signals, tech stack details, business events and website changes, among other data. A tech stack is the set of technologies a company uses.

His questions line up with those categories. Roles, emails and phone numbers cover who to contact and how. Tech stack details cover the software, while growth signals, business events and website changes cover what has been happening.